Aviation and financial systems are examples of high-assurance software, and for decades they have been built from artifacts small enough for a person to hold in mind, according to Anthropic's article on how Datadog uses Claude Code. General software did not get that rigor, the article says, because the cost of achieving it with humans was too high until agents arrived. Keeping each artifact that small is the idea behind Datadog's Temper, the kernel that verifies and runs specifications written by agents.